**Q: I wrapped my skill line in a code fence so that `REVIEW.md` renders nicely. Now the skill seems ignored. Related?**

Yes. For Claude Code's Code Review to include a skill, the `@` line in the root `REVIEW.md` must sit outside any code fence, as a bare line such as `@.claude/skills/api-review/SKILL.md`. Check the text above it too: every HTML comment and every `<pre>`, `<script>`, `<style>`, or `<textarea>` block there has to be closed.

Look at the skill's folder name as well, because it can't contain spaces. A line with a space in its path stays in `REVIEW.md` as plain text, and the check run doesn't report it as a skipped include. All of this assumes that `REVIEW.md` is read from a protected branch, which skill includes require.